Anthropic's Legal plugin for Claude Cowork is open-source on GitHub, alongside the other knowledge-work plugins. Anthropic's guide "How teams at Anthropic use Claude Cowork" says this is because nothing about the plugin is proprietary: "It's system instructions, not case law." The guide describes the plugin as generic out of the box and says it gets good when customized. The version that Anthropic Legal runs internally has the team's playbooks, its risk frameworks and what the team calls the Legal Constitution built in.